Adding an example and asking for uncertainty flags are two practices for improving a week-ahead draft in Claude Cowork. With the first, the user drops an example they like into the working folder, and Claude matches its structure and voice. With the second, the user adds "flag anything you're not confident about" to the prompt, which shows where to look first when reviewing the draft.